`updateMask` set to `loggingConfig` preserves data sharing when you change logging on Claude Models on Google Cloud (Google managed). Request-response logging records prompts and completions, while data sharing gives Anthropic access to Claude Opus 5.6 prompts and responses. They are separate settings. Include this field value in the `setPublisherModelConfig` request that edits logging:

```text
updateMask = loggingConfig
```